# Script, Asset or Reference: Three Planning Examples Compared

Step 2 of the skill-creator guide (plugin-dev plugin, anthropics/claude-plugins-official) plans the reusable contents of a skill for Claude. It applies one method to every concrete usage example: consider how to execute the example from scratch, then identify which scripts, references and assets would help when executing the workflow repeatedly. Scripts are executable code, references are documentation loaded into context as needed, and assets are files used in the output. The guide demonstrates the method with three skills.

| Skill | Sample query | What repeats each time | Resource to store |
|---|---|---|---|
| `pdf-editor` | "Help me rotate this PDF" | Re-writing the same code | The script `scripts/rotate_pdf.py` |
| `frontend-webapp-builder` | "Build me a todo app" | The same boilerplate HTML/React | The template `assets/hello-world/` |
| `big-query` | "How many users have logged in today?" | Re-discovering table schemas and relationships | The file `references/schema.md` |

All three analyses find repeated work, but the work differs in kind. Rotating a PDF repeats code, so `pdf-editor` keeps that code as a script. A frontend webapp repeats its starting project files, so `frontend-webapp-builder` keeps the boilerplate HTML/React project files as an asset; the guide also gives it the query "Build me a dashboard to track my steps." Querying BigQuery repeats the discovery of knowledge, so `big-query` documents the table schemas in a reference file.

Running this analysis over each concrete example produces the list of reusable resources that establishes the skill's contents.